A customer-support bot marks its tool list and system prompt for caching. A small follow-up request then fails with a 400 `thread_unsupported_request`, although the developer counts only three cache markers in it.

The bot uses message threads, a Claude Messages API beta (header `message-threads-2026-08-12`). Any request with `thread` may carry at most 4 `cache_control` breakpoints, and a fifth returns that error. The top-level `cache_control` counts as one. Breakpoints placed on `system` and `tools` in the create request count again on each continue request, even though continue requests omit those fields.

Here the tally is one on `tools`, one on `system`, the top-level one, and two on message blocks, which makes five. Removing one message-block breakpoint from the failing request brings it to the limit of four.